The `task` variable holds the first prompt that the Claude API's Python orchestration mode example sends to its agent, which can spread the work across parallel subagents. It has two possible origins:

```python
task = (
    sys.argv[1]
    if len(sys.argv) > 1
    else "Explore the current directory, then give a thorough review: what it does, "
    "code-quality issues, and concrete improvements."
)
```

A command-line argument wins when one is present. Otherwise the built-in prompt asks for an exploration of the current directory and a review covering its purpose, its code-quality problems, and specific ways to improve it.